**What's the hidden trap in Optiver's market-data test for AI models?**

Timestamp precision. Optiver, a global trading firm, gives models trade messages from several data feeds and asks which are worth combining. Each message carries a nanosecond timestamp that has to be analyzed without losing precision. A common mistake, made by humans and models alike, is converting those timestamps to standard floating-point data types. The conversion rounds them, and the rounding distorts the downstream analysis by introducing a timing pattern that isn't real. An analyst or model that misses this ends up reasoning about an artifact of the data type.